**Signing in with a Google account, and why saved credentials can be ignored**

Claude Code skips the credentials from a Google account sign-in whenever `GOOGLE_APPLICATION_CREDENTIALS` is set, because it uses the file named by that variable instead. Anyone authenticating to Claude Models on Google Cloud (Anthropic managed) with a Google account therefore has to leave the variable unset. The sign-in must use the account that was granted the `roles/claude.user` IAM role, and it produces Application Default Credentials through this gcloud CLI command:

```bash
gcloud auth application-default login
```